# How much async to give up: no calls, one call, or all of them

Async tools in the Claude Messages API let a call have a running result (`status: "running"`) and late results that follow it, with the wait tool listed in `tools`. Fixes for its 400 errors differ in scope.

**Give up nothing.** A slow custom tool called from code that Claude wrote (programmatic tool calling) can't be async; a running result for it returns ``a `tool_result` for a call made by a program``. That call needs a final result instead. To avoid the error, set `"allowed_callers": ["direct"]` on the tool or leave `allowed_callers` out. Claude then calls the tool directly, and a direct call can be async. Likewise, `does not support async tools` clears by moving to a model that supports the feature.

**Give up one call.** A progress update or call-ending late result can't carry `tool_reference` blocks, and Claude doesn't receive blocks that are deleted. If Claude might need them, make that one call ordinary and put only those blocks in its single final result. The other calls can stay async, and the wait tool remains in `tools`.

**Give up all of it.** Two situations require turning every async call into an ordinary call and removing the wait tool:

- The error is `does not support async tools` and the current model has to stay.
- The error is `not available for HIPAA-configured organizations`, which means the organization has HIPAA readiness enabled and async tools aren't available to it.

Conversion invalidates the prompt cache from the first edited message on, or from the start when the wait tool is removed. With thinking blocks in responses, it can also fail the prefix check. On a message thread, edit your own copy and replay the conversation in a new create request.